**We lower `effort` dynamically for simple follow-ups. How much of the Claude API prompt cache does that cost? I've seen conflicting answers.**

The answers conflict because part of the cost depends on the model. On every model, changing `effort` or `thinking` at the top level of the request invalidates the messages cache, meaning the cached conversation history. What happens to the other two tiers, tools and system, is model-specific: on models that render the thinking configuration ahead of tools and system, those caches are invalidated as well, so nothing is left. To avoid the loss, pin both settings per route. Give each endpoint or workflow one fixed thinking and effort configuration instead of choosing the values request by request.